**Q: When did plan mode in Claude Code get its own subagent? I'm also curious whether Claude always starts subagents from scratch on one fixed model.**

The Plan subagent was introduced for plan mode in Claude Code 2.0.28, released on October 27, 2025. That version also answers your second question with a no on both counts. It let Claude choose to resume subagents, so a subagent does not always have to begin anew. It also let Claude dynamically choose the model that its subagents use. Both changes were described as choices Claude can make, so resuming a subagent or picking its model is an option available to Claude.